In the chat window Mei built on the Python Agent SDK, notices about tasks sometimes show up in the same bubble style as text a person typed. She has been matching phrases in the text to guess which is which.

The `origin` field of the `UserMessage` dataclass, the SDK's type for user input, is a better signal. Its type is `MessageOrigin | None`, and it states the message's provenance, meaning where the message came from. It is populated on injected turns, such as task notifications and peer messages.

```python
if isinstance(message, UserMessage) and message.origin is not None:
    print("attributed message:", message.origin)
```

Two limits apply. The field requires Python Agent SDK 0.2.137 or later, so Mei should check her installed version first. It is also `None` whenever the CLI didn't attribute the message, so `None` tells her only that no provenance was supplied.